**Settings Claude Desktop can't take from the previous bootstrap response**

An administrator running a bootstrap server, the HTTPS endpoint that gives Claude Desktop its per-user configuration, shouldn't expect credentials, MCP servers, permitted folders, or the availability of the Claude and Code tabs to carry from one launch to the next. About the inference provider, a device can remember just two things: that the server chose the Claude API, and that the server's connection differed from the one configured on the device. These limits define the small record that each device keeps from its last applied response.